Code with Claude, Anthropic's series of developer events, is free. That applies to both ways of taking part: attending in person and watching the livestream. The two routes differed in how people got access, since in-person seats were limited and given out by application, while livestream access came through registration, but neither carries a charge.